Looking up a USPTO prosecution file history, finding cited prior art, searching by assignee, pulling the details of a patent, or running a keyword search for prior art are all tasks Claude can perform through one connector in the Claude marketplace. That connector comes from DeepIP, an AI patent intelligence platform, and patent search is among its listed capabilities.